A warehouse inventory agent has a dozen in-house tools. The developer already stopped its script runner from supplying links, then noticed that the stock lookup tool's error messages repeat Claude's input word for word, web addresses included.

For the web fetch tool in the Claude Messages API, client-side tool results are by default an allowed place for a URL to appear, even when they contain text Claude wrote. Code runners are one example, and an error message quoting its input is another. To exclude every client-side tool result at once, the developer sets `client_tool_results` to `{"type": "none"}` in `url_sources`, the parameter that controls URL sources:

```json
{
  "type": "web_fetch_20260318",
  "name": "web_fetch",
  "url_sources": {
    "client_tool_results": { "type": "none" }
  }
}
```

User messages and earlier web search or web fetch results keep their default of `{"type": "all"}`. A URL found only in client tool output returns `url_not_in_prior_context`. The setting also works with `web_fetch_20250910`, `web_fetch_20260209` and `web_fetch_20260309`.